Twelve weeks into testing an AI tool for drafting proposals, a sales enablement lead at an equipment supplier has no improvement to report. She is tempted to ask for another quarter in the hope that something appears. Anthropic's Enterprise AI Transformation Guide advises resisting the urge to extend pilots indefinitely. Its words are: "if you're not seeing results by week 12, you likely need to adjust your approach or use case, not your timeline." The guide's schedule explains why. Most successful pilots run 8-12 weeks, measurable efficiency gains typically emerge by week 4-6, and quality improvements and adoption patterns become clear by week 8-10. By week 12 those points have passed, so her likelier fix is to change how the pilot is run or to choose a different use case.